**Q: How did Anthropic parallelize its test listener if results have to be applied in order?**

The ordering requirement turned out to be narrower than the original design assumed. The listener is the part of Anthropic's test impact analysis service that records results from every CI run. In February, after the strain first seen in October 2025 returned, the team recognized that the listener didn't need one single writer overall. It needed a single writer per package to order the test results for each section of the codebase correctly. Claude generated the code to split each package's state into a shard with its own worker. Sachin Malhotra reported in September 2026 that the team expected this second patch to be fleeting but didn't realize it would buy only 29 days.